**Retrospective on a noisy verifier for the Access Transparency transparency log**

Consider a team whose verification job for the transparency log (beta, read through the Compliance API) raised three false alarms in its first week and also had one real weakness.

The first alarm fired when an entry bundle contained a leaf whose event was absent from the Activity Feed. That ordering is normal. An Access Transparency event is appended to the log once it becomes eligible to be served and only then appears on the feed, so the entry can lead the event briefly and never discloses it early. The team also stopped expecting events immediately, since they arrive on the feed within 2 business days of the access.

The second alarm came from `GET /inclusion` answering `404` for an event that had just appeared. A proof exists only after a checkpoint covering the event's position is published, which normally happens very shortly afterward. The job now waits briefly and asks again.

The third alarm treated `429` and `503` as verification failures. A `429` reflects the Compliance API rate limit, which the log endpoints share and which applies to each parent organization, so the job now honors `retry-after`. A `503` means the log is temporarily unavailable, and the job retries with backoff.

The real weakness was that the job discarded its checkpoint on exit. Without a saved one, it could show only that the log was consistent that day. The last verified checkpoint now goes to durable storage, which extends the claim back to when the team began watching. The job runs hourly, above the daily minimum, and new checkpoints are published whenever the log grows.